A technical writer browsing Anthropic's claude-cookbooks repository wants to read the sample code behind the tutorial on exploring a codebase that an agent has never seen. She looks through `managed_agents/example_data/` and finds no folder for it.

The folder was never checked in. The Claude Managed Agents notebook `CMA_explore_unfamiliar_codebase.py` runs against a repository small enough to be generated in memory by a helper function:

```python
utilities.make_unfamiliar_repo_zip()
```

Anthropic gives two reasons for this choice. The helper is shorter and easier to read than a directory of stub files would be, and it keeps the fixture's planted trap in one obvious place. That trap is a stale `ARCHITECTURE.md`, which describes an old monolithic layout that no longer matches the real microservices code. To see the sample repository, the writer reads the helper.